A commerce agent may ship its first version with only some of its role's flows active while keeping copies of the others in the project. Moving a flow one level deeper is enough to hide it, since the loader in `anthropics/commerce-agents`, `load_skills` in `commerce-common/commerce_common/skills.py`, looks at direct children only. When the flow is wanted later, `/add-commerce-flow` from the commerce-builder plugin returns it to the top level. The holding directory is `skills/_staged/`.